**An unexpected first tab in a shared workbook**

A school's office manager receives an enrollment workbook from a coworker and finds a tab called `Claude Log` ahead of all the others. The coworker insists the logging was switched off last week.

The tab comes from session logging in Claude for Excel, an off-by-default setting that records conversation summaries in the workbook. While it is on, Claude maintains `Claude Log` as the workbook's first tab and appends one row per exchange. Each row gives the date, a summary of the user's request, what Claude did, and the result.

Both people are right, because the sheet is ordinary workbook content. It goes wherever the file is shared, and turning session logging off doesn't remove it. The sheet remains until someone deletes it, so the office manager can delete the tab if nobody needs the history.